After ten years as a restaurant manager, Marcus is considering a move into supply chain operations. Part of what he needs is public, such as what the roles involve and what his target companies are like. The rest sits in his own tools, where he keeps his career materials. So far he has looked through each place separately and compared them by hand.

Research, the in-depth analysis feature in the Claude app, covers both places. It searches across the user's tools and the web, so Marcus is not limited to online results alone. He enables Research from the (+) menu in the chat bar and asks for an analysis of the operations roles he has in mind. The result is a thorough report with source citations. For a single quick fact, such as one skill-building program, Web Search is the better fit.